Deepak, a product manager for a scheduling tool, writes his flow descriptions in a shared project doc on Google Drive. After each prototype is built, someone has to remember to paste its link into that doc, and stakeholders often ask where it went.

When the prototype is built in Claude Cowork, the Google Drive connector handles both ends of that routine. It reads the flow description, and it writes the prototype link back to the project doc. Deepak sets it up under Customize → Connectors in Cowork, where connectors link Cowork to outside systems, and he controls its permissions and access. This connector is optional for the clickable prototype workflow. Without it, the flow description can go into the working folder on his machine that Cowork reads from.